`diagnostics` and `usage.cache_read_input_tokens` are complementary fields in a Claude API response. The first comes from cache diagnostics, which compares the structure of a request with the structure of the previous one and does so independently of whether the prompt cache actually hit. The second is the usage figure that drops to zero when the cache is missed. Read the comparison result together with the usage field when investigating a miss.